Picking how hard the model should think is the open ticket on a language-learning app that corrects learners' short essays. A colleague suggests copying the setting that won the team's comparison on Claude Fable 5 and moving on.

The setting in question is effort, the primary control for trading off intelligence, latency and cost on Claude Fable 5.1. Its default is `high`, and that is the place to begin. From there, run the app's own evals, in this case a set of graded essays, at `low`, `medium`, `xhigh` and `max`, and compare.

Copying the old winner is unreliable because an effort level's name doesn't correspond to the same amount of thinking across models. `medium` on Claude Fable 5.1 is a different quantity from `medium` on Claude Fable 5, so the sweep should be run again on the new model.